Matching by timestamp keeps failing for a marina operator's developer. She wants to pair each upload that Claude refused with the entry in her scanner's own log, and she expected Anthropic's audit entry to show the file's name.

Her organization uses Inference hooks, the Claude Enterprise feature in which an AI security server allows or denies requests, along with file checks, which are in beta. Denials are recorded in the organization's Activity Feed, and each denial record carries identifiers for joining it to the matching record in her own system. Joining on those identifiers replaces the timestamp guesswork.

The file's name won't come from the feed. A record for a denied file, or for a file that proceeded because no verdict could be obtained, says that it concerned a file and holds no other file data. Any details she wants to report must come from her server's records.